**Q: A customer went quiet and their inquiry is now marked stale in claude-for-manufacturing. That's effectively a decline, so we drop it, yes?**

No. The plugin's intake form contract says of the `quote-build` skill: "Never read stale as declined". When `inquiry_state` is `stale`, `quote-build` has two options: quote with exclusions that name the unanswered questions, or do not quote.

The contract keeps two fields apart. `inquiry_state` tracks where the inquiry is in its own life: open, stale while waiting on the customer, or superseded by a revision. `bid_decision_state` tracks whether a human has ruled on it. A stale inquiry's `bid_decision_state` is still `draft`, and only an estimator declines an inquiry.